The LegalZoom connector for Claude, which combines AI-powered document review with attorney guidance, provides eight tools. Their exact names are:

```
check-attorney-consultation-entitlements
get_consultation_topics
get_valid_locations
get_attorney_availability
request_attorney_review
attach_document_to_attorney_review
prepare_document_upload
add-bap-to-cart
```

The first and last names are written with hyphens, while the six between them use underscores. All eight appear under "Tools" on the connector's Claude marketplace page.